**Reference: when a zero or low value does not mean low use**

A small number from the Claude Enterprise Analytics API sometimes reflects what the API leaves out. In the table, CMEK means customer-managed encryption keys, and a cloud session is a Cowork session run in an Anthropic-managed environment rather than on the user's machine.

| Value | Condition | Effect |
| --- | --- | --- |
| Claude Code activity | Claude Code used through Amazon Bedrock | Not returned for that usage |
| `lines_of_code` (added and removed), `commit_count` | CMEK | Can be zero |
| `pull_request_count` | CMEK | Can be below the real number |
| Skill usage, and Cowork skill counts in user activity | CMEK, skill started in Claude Code or Cowork by a slash command such as `/skill-name` | That use is not counted |
| `connectors_used_count` | Cloud sessions, dates before November 9, 2026 | Most successful calls omitted |
| `connectors_used_count` | Cloud sessions, most recent available day | Can be low until the next day's data arrives |
| `distinct_connectors_used_count` | Cloud sessions, dates before December 14, 2026 | Most connector use omitted |
| Per-connector `distinct_user_count`, `unclassified_call_count` | Cloud sessions, dates before December 14, 2026 | Most connector use omitted |

The three code-change fields sit in user activity under `claude_code_metrics.core_metrics`. Under CMEK, skills that Claude invokes without a slash command continue to be counted.

Both `connectors_used_count` and `distinct_connectors_used_count` are user activity fields, affected in `cowork_metrics` and in `chat_cowork_unified_metrics.sessions`. The per-connector fields come from connector usage. For dates before December 14, 2026, one user's record can show connector calls next to zero distinct connectors for the same day.